**I've got my overall portfolio return from Claude, but I want to know which individual stocks are dragging or look expensive. What do I ask?**

Ask for position-level analysis. In the Analyze phase of Claude Academy's portfolio performance review workflow, the example prompt does it with three instructions, applied to data retrieved earlier from FactSet:

```
Rank holdings by YTD performance and identify any laggards. Calculate which positions have beaten or missed earnings expectations in the last quarter. Assess relative valuation by comparing each stock's forward P/E to its 5-year average.
```

The year-to-date ranking finds the stocks that trail, the earnings check separates beats from misses, and the forward price-to-earnings comparison measures each stock against its own 5-year average. The workflow assumes that the necessary integrations are enabled in Claude.